**Planning with Opus and executing with Sonnet in Claude Code**

Some Claude Code users want Opus, the recommended model for complex, multi-step work, to handle planning, and Sonnet, which suits lighter and well-scoped tasks, to carry the plan out. One model alias sets up that split: `opus` runs during plan mode, and Claude Code changes to `sonnet` once execution begins. The alias is `opusplan`.

```bash
claude --model opusplan
```